**Q: I thought Claude's written output was something you copy into another tool before teammates can comment on it. Is there a shared document option inside Claude?**

There is: the Docs template for Claude artifacts. A template is the starting point you select when creating an artifact, and Docs starts a document that your team reads, comments on and edits in place, while Claude keeps it current.

Availability depends on your organization's settings. Docs is on by default on Claude Team plans, and on Enterprise plans it turns on by default on October 15, 2026. An admin can switch it on or off under Templates in Organization settings > Artifacts.